Agent pauses applied after a backup don't hold through a database restore in self-hosted Claude Managed Agents: the restore lifts them, including pauses from risk detection. Follow the procedure "Keep a pause through a database restore" unless you're sure that no agent was paused and no sandbox was force-stopped since the backup. That procedure returns you to the regular restore steps.